**Getting a PDF or image through after links are disallowed**

A service that used to hand Claude linked invoices can keep running after its organization disables URL media, provided it changes how the file travels. Encoding the file as base64 works, and so does uploading it with the Files API and referencing the returned `file_id`. Leaving the `url` source in place does not: while **Allow images and PDFs by URL** stays off in the Claude Console, every Messages API request containing such an image or PDF fails, and the error code it reports is `organization_media_urls_disabled`.